**Q: Our dependency bot auto-merges every minor bump on the grounds that SemVer forbids breaking changes there. Does that guarantee hold strictly for the Anthropic Go SDK?**

Not strictly. The Go SDK generally follows SemVer (semantic versioning, where incompatible changes normally need a new major version), and backward compatibility is taken seriously, but two categories of backward-incompatible change may be released as minor versions:

1. Changes to library internals that are technically public yet are not intended or documented for external use.
2. Changes that aren't expected to impact the vast majority of users in practice.

If your code reaches into exported but undocumented internals, the first category applies directly to you, and a minor upgrade could break your build. Running your tests before the bot merges is a sensible check.